**Briefing for organization administrators: Claude Code 2.1.304**

Four entries in the Claude Code 2.1.304 changelog bear on organization-wide controls. Two concern policy inside Claude Code sessions, and two concern Code Review.

**1. Managed mods can cap a setting.** Mods act through hooks, and their `settings.read` hooks now receive every settings layer and rewrite the merged result. This lets a managed mod treat the organization's value as an upper limit. It includes `cleanupPeriodDays`, which the retention sweep uses.

**2. Plugin-only hook policies now affect tool grants.** The change applies under a policy that allows hooks from plugins only. If a skill is used in the main conversation and the policy keeps its hooks out, that skill no longer gets its `allowed-tools`.

**3. Code Review has levels.** There are three: Quick, Standard and Deep, with Standard as the default. Owners choose the level for the organization, and they can give individual repositories a level of their own.

**4. Whole-organization coverage.** Code Review admin settings gained an option to review every repository in a GitHub organization. Repositories added later are included, and nobody has to select them one by one.

**Points to check after the release**
- Whether any skill in use has both hooks and `allowed-tools` while the plugin-only hook policy is on.
- Which Code Review level the organization should run, and which repositories should differ from it.
- Whether reviewing every repository suits the organization better than a hand-picked list.